**Switched on, but still off**

Ines turned on Code Mode, the experimental Claude Code feature in which Claude writes scripts that call its tools, yet nothing changed. Her Mac gets its Claude Desktop on third-party (3P) configuration from an MDM profile.

On a device configured from a bootstrap server or a managed source such as an MDM profile, Code Mode stays off while any of these is true:

* `allowedEgressHosts` doesn't contain `*`, unless the administrator allows Code Mode where the sandbox is required
* `allowedWorkspaceFolders` is set
* `disabledBuiltinTools` removes a tool from Code sessions
* `builtinToolPolicy` sets a tool or a rule to `"ask"`

Her company sets `allowedWorkspaceFolders`, which explains it. A teammate still sees Code Mode in an older remote session, because a session already running in Code Mode on an SSH host can stay in it until the user archives or deletes the session.